Helm's `values.yaml` is the first thing that an engineer prepares when deploying a Claude Enterprise MCP tunnel to Kubernetes. It identifies the tunnel by ID and domain, lists the routes to MCP servers, and takes extra values if the network has a forward proxy. The file contains no token, only the names of Kubernetes Secrets. Storing the connect token in its Secret is a separate step before deployment.

```yaml
tunnel:
  id: tnl_01...
  domain: abc123.tunnel.anthropic.com
  connectTokenSecret: tunnel-connect
certificates:
  setupTokenSecret: tunnel-setup
gateway:
  config:
    routes:
      docs: http://docs-mcp.example.corp:8080
```